Optiver is a global trading firm driven by technology and research. It began in 1986 on the floor of the European Options Exchange in Amsterdam and now provides liquidity across more than 100 exchanges, using its own capital. Anthropic's customer case study of the firm reports 2,000 people writing code across engineering, trading and research in APAC, the US and EMEA. Together they develop the models, systems and strategies behind more than 10 million trades a day. The Anthropic product featured in the study is Claude Code.